**Quick curl to list a Plugin's installation settings?**

This calls List Plugin Installation Settings in the Claude API's Plugins API:

```bash
curl https://api.anthropic.com/v1/organizations/plugins/$PLUGIN_ID/installation_settings \
    -H 'anthropic-version: 2026-10-21' \
    -H "Authorization: Bearer $ANTHROPIC_API_KEY"
```

Set `PLUGIN_ID` to the `plugin_`-prefixed ID of an organization-owned Plugin; a member-owned one returns 404. Set `ANTHROPIC_API_KEY` to an Admin API key with `read:plugins` or `read:org_audit`, or to a Compliance Access Key with `read:compliance_org_data`, which is accepted only while the Compliance API is enabled. The `anthropic-version` header is needed because the request sends no `anthropic-beta: ce-plugins-2026-09-01` header. The call works for Claude Enterprise organizations only, not for Claude Platform (Claude Console) organizations or those with HIPAA readiness enabled.